**Q: I want to add a review rule for some hand-written code in anthropic-sdk-ruby. I assume I can put it anywhere in REVIEW.md, since it's just a Markdown file?**

No. In anthropics/anthropic-sdk-ruby, the repository of the Anthropic SDK for Ruby, most of REVIEW.md (the code review instructions) is written by the generator. One part is set aside for rules about reviewing the repository's hand-written code, under the heading "This repository's own rules". Your rule goes there.

The file says of that part: "The generator writes the rest of this file." It adds that a change anywhere else in the file belongs in the generator.